Seven skills carry the rules for using a Dazzer memory, the shared store that a user and their team's AI tools read and save to. One is the entrance (using-dazzer). Others cover when work is captured (capturing-what-settles), how answers come from records (checking-before-answering), how whole documents go in and come back (handing-over-documents), how an agent's place survives a reset (keeping-your-place), how records are saved and changed (saving-and-correcting), and how output is written for its reader (talking-with-the-person). All seven are part of the Dazzer plugin in the Claude plugin marketplace.